A university IT team is building a weekly email digest of changes to Claude in its Slack. The developer pulls events and finds names about agents, proxy profiles and proxy rules, and none of them seems to mention channels or Bundles.

Claude Tag events in the Activity Feed use their own vocabulary, which the digest can translate:

* An **agent** is a Slack channel or a Slack workspace, so `ccr_agent_deleted` means that a channel or workspace was removed.
* A **proxy profile** is a Claude Tag Bundle, so `ccr_agent_proxy_profile_bound` means that a Bundle was attached.
* A **proxy rule** is either a domain entry or the hosts and paths that get a Bundle credential.

Because a proxy rule has two meanings, `ccr_agent_proxy_rule_created` is recorded when a domain entry is added and also when a credential is added. The Claude Tag API is in beta and limited to Claude Enterprise organizations.